A home-repair advice app runs a search for every user question and then downloads every result page before asking Claude anything. Most of those pages turn out to be irrelevant, and the developer wants the model to choose what is worth reading.

Claude Platform's cite-then-fetch pattern does this by pairing the web search tool with the web fetch tool. Search surfaces candidate URLs, and fetch retrieves full page content for the relevant ones. Claude runs a search, inspects the snippets, picks the two or three results that actually look relevant, and fetches only those, which avoids fetching everything upfront. The `tools` array for the Claude API request is:

```json
{
  "tools": [
    { "type": "web_search_20260209", "name": "web_search" },
    { "type": "web_fetch_20260209", "name": "web_fetch" }
  ]
}
```

With both declared, the developer can drop the download-everything step.